Fast mode in Claude Code became supported on Google Cloud according to an entry in Anthropic's changelog dated November 10, 2026. The support applies to the model Claude Fable 5.2, and it covers three Google Cloud regions: Global, US, and EU. The entry ran under the headline "Fast mode in Claude Code is now supported on Google Cloud."